**How many skills fit in one Claude Managed Agents session? And how is that counted once several agents are involved?**

The ceiling is 500 skills per session. For a multiagent session, gather the skills of every agent in that session, remove the duplicates, and count what remains; that deduplicated total is what must stay within 500.

Suppose agent A has 200 skills and agent B has 250, with 100 of them attached to both. The session's count is 350, since each shared skill is counted once. Two agents with 260 entirely different skills each would total 520 and exceed the limit, even though neither agent is near 500 alone. Skills are a beta feature of Claude Managed Agents, and mounting more of them also lengthens sandbox startup.